**Does the order of thinking blocks in my history matter?**

*My serializer regroups content blocks before resending them to Claude Opus 5.6 on the Claude API. I assumed order was cosmetic, but now requests return 400.*

Order matters. Claude Opus 5.6 has preserved thinking, which ties each thinking block to the content that preceded it. When you send the history back, a prefix check confirms that this earlier content is still what it was when Claude produced the block. The check fails if your code changed anything ahead of the block, or if a thinking block that sat between other thinking blocks was moved or omitted. In those cases the API rejects the request with a 400 stating that the block "is bound to a different conversation". Have the serializer return the blocks in their original positions.